A reviewer at a home-insurance quoting startup spots what looks like a bug in a pull request. The Python script should show every active Claude project area in an internal portal, yet it passes a limit of 10, and the company has dozens.

The code is correct. It lists workspaces, the organization's separate areas for Claude API usage, through the Admin API:

```python
import anthropic

client = anthropic.Anthropic()

workspaces = client.organization.workspaces.list(limit=10, include_archived=False)

for workspace in workspaces:
    print(f"{workspace.id}: {workspace.name}")
```

In the Python SDK, iterating over the result fetches more pages automatically as needed. `limit` therefore sets the page size, not the total, and the loop continues past the tenth workspace. A hand-written paging loop is unnecessary. The call needs Admin API credentials, here an Admin API key in `ANTHROPIC_API_KEY`. The default workspace appears only when `include_default=true` is passed.